**Getting a first `CLAUDE.md` without writing it by hand**

A project that has no `CLAUDE.md` yet, meaning no briefing file to tell Claude Code about its commands and conventions, does not have to begin from an empty page. Claude can look through the code and produce an initial version itself. The developer then checks the draft, removes whatever is wrong and commits it, which takes about five minutes. The command that generates this starting file is `/init`.